Suppose one application uploads a Skill through the Claude API for a single user's session. A different API key that reaches the same workspace can still read that Skill, use it in requests, or delete it. No per-user, per-conversation or per-session restriction applies. This behavior follows from the access model of custom Skills, the Agent Skills bundles that developers upload themselves: they are workspace-scoped, shared with every key that has access to the workspace.